`client.beta.webhooks.unwrap()`, the beta SDK method that verifies Claude Managed Agents webhooks, needs the raw request body as its input. Framework features that re-serialize JSON, such as Express `.json()` or Flask `.get_json()`, change the bytes, and the MAC (the signature's message authentication code) then fails to match. In Python with Flask, the raw body comes from `request.get_data(as_text=True)`:

```python
event = client.beta.webhooks.unwrap(
    request.get_data(as_text=True),
    headers=dict(request.headers),
)
```